**Q: Where do I go to cancel Claude Team?**

Go to Organization settings > Billing. That is where an organization's Claude Team plan subscription is canceled, and you need to be an Owner or Primary Owner of the organization to do it. If you have a different role, ask an Owner or the Primary Owner to open Organization settings > Billing and cancel for you. Canceling stops the charge for the next billing cycle. It doesn't cut anyone off that day, because your team can keep using Claude until the end of the current billing cycle.